**Five mistaken assumptions about changing a Claude integration**

*"Amazon Bedrock is a single integration."* Anthropic documents two. The one that goes through `bedrock-runtime` with the `AnthropicBedrock` client is documented as legacy. It offers both global and regional endpoints, and certain features are not supported on it, so code on that route should be compared with its list of unsupported features.

*"Moving to Google Cloud means swapping one URL."* The Anthropic-managed offering of Claude Models on Google Cloud has a dedicated client, `AnthropicGoogleCloud`, in each SDK language. Credentials and settings are specific to it, and it does not support every feature.

*"The string `files-api-2025-04-14` can be ignored."* Integrations that use it have migration steps to follow. Those steps appear on the Files API page, `https://platform.claude.com/docs/en/build-with-claude/files.md`.

*"Legacy usage reports have to be remapped by guesswork."* The Usage and Cost Analytics API, which returns usage and cost data by dimensions and filters, has a migration table for moving from the legacy reports. The move has conditions: the API needs a beta header, credentials are specified for each organization type and platform, queries are bound by date-range and time-bucket limits, and data freshness is a documented constraint.

*"One upgrade guide covers every API version."* Each Claude API version has a migration guide of its own. The API versions page collects the links, and the guide to open is the one for the version in question.